**What the polling host needs in its environment**

Claiming sessions from a self-hosted Claude Managed Agents environment (beta) in Python takes two values on the host: the environment's ID and its key. They come from `ANTHROPIC_ENVIRONMENT_ID` and `ANTHROPIC_ENVIRONMENT_KEY`. The key authenticates the client and is also handed to the poller, which you consume with `async for`:

```python
key = os.environ["ANTHROPIC_ENVIRONMENT_KEY"]
async with AsyncAnthropic(auth_token=key) as client:
    async for work in client.beta.environments.work.poller(
        environment_id=os.environ["ANTHROPIC_ENVIRONMENT_ID"],
        environment_key=key,
        auto_stop=False,
    ):
        print(f"claimed session {work.data.id}")
        # launch the sandbox here
```

Sandboxes launched from this loop must not receive the key.